More than 10,000 hours of Excel work in McKinsey's private equity practice convinced two people that spreadsheet modeling was too slow and too prone to error. Those two, Philip Borge (CEO and co-founder) and Michael Sakowski (co-founder), went on to build Crunched, an AI analyst for Excel power users that uses Claude. First Round Capital, Y Combinator and 20VC are among the investors behind the company.